**Everything works except documents and slides**

Luca, a sales manager, wants Claude to summarize a proposal deck. In Claude Desktop on 3P, Claude handles his search requests, mail, calendar, and Teams without trouble, but it can't read the PowerPoint file or any Word document. He has been pasting slide text into the chat by hand.

That pattern points to the network. With the local Microsoft 365 connector, the server that Claude Desktop runs on the user's own device, this symptom means that a firewall or proxy is blocking the host that serves the PDF version of the file.

Luca's network team should allow `*.svc.ms` on the firewall or proxy. If the files remain unreadable afterward, the team finds the blocked host in the firewall's or proxy's log and allows that one too.